**I assumed Claude Code screens headers for bad characters no matter which backend I use. Is that right for Amazon Bedrock too?**

That assumption holds only for some backends. Claude Code runs its pre-send check for characters an HTTP header can't carry (a line break, a NUL byte, or anything above `U+00FF`) in two cases: when it sends requests straight to the Claude API, and when it sends them through an LLM gateway. On a third-party cloud provider, Amazon Bedrock being one example, Claude Code doesn't run the check before sending. So on Bedrock you shouldn't count on that check to stop a request and point you to a stray line break or zero-width space in a header value.